**Annotated configuration: the `serve` key under `risk_detection`**

Self-hosted Claude Managed Agents has a server-side switch for risk detection, the feature that checks agents' sessions and can pause agents automatically. To turn the feature off on the server, the settings file gets this value:

```
risk_detection:
  serve: false
```

**Whether you need it.** Smaller changes are made in the console. Under **More actions** (⋯), **Select agents** changes which agents are reviewed, and **Turn off risk detection** stops the checks. The `serve: false` edit is for the case where the feature should be off on the server as well.

**What comes before the edit.** Look for agents that risk detection has paused and that you want to run again, and resume them now. After the feature is off on the server, the console can't resume them. Resuming is done by an administrator, who opens the agent's page and clicks **Resume**. Two limits apply to that click. The sandboxes that the pause ended are not restored, and the next check can pause the same agent again.

**What comes after the edit.** Changing the file is followed by a separate step: apply the change.

**What can override it.** On Docker Compose, check `.env` for a line that sets `CMA_RISK_DETECTION__SERVE`. When such a line exists, it wins over the settings file, so `serve: false` does not decide the outcome while the line remains. Delete the line, then follow the Docker Compose restart step.

In order, a full shutdown on Docker Compose means resuming the agents you still need, setting `serve: false` and applying it, removing the `.env` line if there is one, and restarting.